Withdrawing consent for future research gets a participant's stored specimens destroyed on request, at any time, but data already produced from them may be kept. The protocol also has to name a storage duration (up to 15 years and indefinitely are the sample wordings) and a location, either a biorepository or a sponsor facility. Contact details are held apart from the specimens, and only participants who agreed may be approached about further studies. Anthropic's clinical-trial-protocol skill, in the anthropics/healthcare repository, places these rules in Section 10.4.